An HR business partner sees a protective label at the top of every investigation note and tells her team the notes are therefore protected. A junior lawyer is unsure and checks.

The notes came from the employment-legal plugin in Anthropic's claude-for-legal repository, and its internal-investigation skill contradicts her assumption in bold: "Marking does not create privilege." The label is a work-product header, which Claude places on each file the skill produces. It reflects the intended protection and is important to include, but it does not itself establish privilege.

According to the skill, whether a given output is actually privileged depends on three things: whether the investigation is attorney-directed, the purpose for which the documents are created, and how they are subsequently used or disclosed. The junior lawyer keeps the header in place and takes those three questions to the supervising attorney.